**I've used `clear_thinking_20251015` for a while. If that one is allowed on message threads, can I pick whatever `keep` value suits me?**

No, the exception covers a single configuration. Message threads (beta, the `thread` field on the Claude Messages API, header `message-threads-2026-08-12`) accept context editing only as `clear_thinking_20251015` with `keep: "all"`. The same edit with a different `keep` value is unsupported on a thread, and so is every other kind of context editing.

You have two ways forward. Set `keep: "all"` and stay on the thread, or keep your current context editing setup and send the requests without `thread`, which means uploading the full conversation on each turn instead of only the new messages.